**I'm new to JSON Schema. The strict tool examples for Claude's Messages API all have `"additionalProperties": false`. What does it do, and can I put it only on the outermost object?**

That setting closes an object: the tool input can't carry any field that the schema doesn't name. If an object lists only `drawing_set_id` and `revision`, no third field is allowed in it.

Once at the top isn't enough when your schema has more than one object. Strict tool use, the feature you turn on with `"strict": true` so that Claude's tool input matches your `input_schema`, requires `"additionalProperties": false` on every object. In Python, a Pydantic class with `model_config = {"extra": "forbid"}` produces the setting when you generate its schema.